**Four kinds of hands-on tools on Claude Platform**

Claude Platform offers several tools for hands-on work. They differ in how they are organized, and that organization shows what an integrator has to learn first.

**Command-driven tools.** The Text Editor tool and the Memory tool both work through commands, so learning either one begins with its command set. Each then adds something of its own. The Text Editor tool has a schema, which describes the shape of its input, and a reference implementation that a developer can study. The Memory tool is organized around a directory structure.

**A tool with a security side.** The Bash tool resembles the Text Editor tool in two respects: it too has a schema and a reference implementation. It also carries security considerations, and these belong in any plan to adopt it. Copying the reference implementation does not replace reading them.

**A toolset.** Computer Use is packaged as `computer_toolset_20260801`. A toolset is a group of member tools rather than one tool. This one accepts configs, offers batch actions, and uses `toolset_name` on results, so code that handles results has to account for that field.

**Tools for running code.** The Code Execution tool covers file upload and container reuse. Programmatic Tool Calling, usually shortened to PTC, is a separate feature: it lets tools be invoked from code, and it follows a script execution model.

A developer can sort a requirement by its key noun. Commands point to Text Editor or Memory, member tools point to Computer Use, containers and uploaded files point to Code Execution, and tool calls issued by a script point to PTC.